The Model Context Protocol (MCP) Authorization Interest Group leaves two neighboring areas to other parts of the MCP community. Transport security, meaning TLS, mTLS, and certificate handling, belongs to the Transports WG (Working Group). Server identity, provenance, and trust signalling belong to the Server Card / Registry efforts. Both areas are out of scope under the group's charter.